Seeing `api_key_not_restricted_to_organization` in a Compliance API response says something about when the key was made. The code sits in `error.details.error_code` on an HTTP 400 whose `error.type` is `invalid_request_error`. It concerns a linked Claude Console organization with Enterprise Frontier Safeguards, and it is returned for a key that was created there before the Compliance API turned on for that organization alone. A key from that earlier period can cover every organization under the parent, which is the cause of the error.